# Into and Out of a Dazzer Memory: Four Skills Compared

The Dazzer plugin, listed in the Claude plugin marketplace, gives AI tools a memory together with skills that state Dazzer's rules for using it. Four of those skills govern how information enters the memory and how it comes back out. The descriptions below follow the plugin's marketplace listing.

| Skill | Question it answers | What it covers |
|---|---|---|
| `capturing-what-settles` | When is work captured? | At each boundary where a decision, fact or correction settles, or a task finishes |
| `saving-and-correcting` | How is a record saved and changed? | One live answer per claim, corrections that replace rather than duplicate, subjects that only gather |
| `handing-over-documents` | How does a whole document get in and get read back? | Writing that was read, handed over with its description; a file or folder sent over the web; a document read back quoted |
| `checking-before-answering` | How does Dazzer answer from what is recorded? | One live answer per question, the whole picture for a topic, the record for a name |

The first two rows divide timing from method. Capturing includes confirming what is already recorded and saving what is new, while `saving-and-correcting` requires that every fact carry a quoted source and its connections.

Saving and answering also mirror each other. A claim is kept with one live answer on the saving side, and a question receives one live answer on the answering side. When an answer is given, `checking-before-answering` calls for each claim in it to be anchored in a returned record.